**Choosing an end time that avoids incomplete usage data**

The most recent stretch of a usage report may be only partly filled, because responses come from an export and anything after that export's timestamp is incomplete. Keeping `ending_at` at or before that timestamp gives stable results. Get Token Usage By Dimension (`GET /v1/organizations/analytics/usage`, a beta Claude API endpoint unavailable with HIPAA readiness enabled) reports the timestamp in RFC 3339 form as `data_refreshed_at`. An empty `data` array paired with a null `data_refreshed_at` means no export has reached any part of the range yet.